Image content blocks are cacheable in Claude prompt caching when they appear in user turns of the `messages.content` array. Their presence also matters for invalidation: adding an image or removing one, at any position in the prompt, invalidates the messages cache. The two earlier levels of the cache hierarchy, which hold the tool definitions and the system prompt, remain valid after such a change.